An engineer who lives several hours away by train is booking tickets for a day of talks about building with Claude. He has to choose his outbound and return trains, and he also wonders whether he can see everything and whether Japanese will be spoken.

According to its agenda, Code with Claude Tokyo was a one-day program. It opened with check-in and breakfast at 08:00 and ended with an evening reception from 18:00 to 20:00, so those times set his travel window. Seeing everything was impossible, because sessions ran in parallel on a main stage, on a breakout stage and in workshops. At 10:30, for example, "What's new in Claude Code", "Memory and dreaming for self-learning agents" and the workshop "Picking the right model" all started together. Many sessions were marked as presented in Japanese, which gave him a second way to choose among overlapping slots.